**What does the proxy + CA config look like for a Claude Desktop SSH session on Linux?**

Both values go in the `env` block of `~/.claude/settings.json` on the Linux remote machine:

```json
{
  "env": {
    "HTTPS_PROXY": "http://proxy.example.com:8080",
    "NODE_EXTRA_CA_CERTS": "/etc/ssl/certs/example-ca.pem"
  }
}
```

`HTTPS_PROXY` holds the proxy's URL, and `NODE_EXTRA_CA_CERTS` holds the path to the CA (certificate authority) certificate file. Swap in your own proxy address and file path. When `settings.json` already contains keys, preserve them and add these variables to what is there. After saving, resend your message to Claude in Desktop.